**Q: I updated a tool's schema partway through a session but kept its name. Surely giving the new version a different name solves the thinking problem cheaply?**

A rename-and-withdraw workaround does exist, but it is rarely worth it. On Claude API models with preserved thinking, such as Claude Fable 5.1, each `thinking` block's `signature` records the set of `tools`, so a changed definition invalidates the block. Without the `inline-tools-2026-09-15` beta, a same-name definition change has no natural append-only form, and neither does a connector that re-lists its tools. If your platform offers that beta, measure its append-only form as an option. Otherwise, measure the cost, set `prefix_mismatch_behavior` explicitly, and log the mismatches.